**`restart`, `stop_grace_period` and `logging` in the tunnel stack**

`restart`, `stop_grace_period` and `logging` carry identical values on the `cloudflared` and `mcp-proxy` services in the reference compose file for MCP tunnels on Claude Platform (research preview):

```yaml
restart: unless-stopped
stop_grace_period: 30s
logging:
  options:
    max-size: "10m"
    max-file: "3"
```

The restart policy is `unless-stopped`, the stop grace period lasts 30 seconds, and the log options set a maximum size of `"10m"` with a maximum file count of `"3"`. The `setup` service in the programmatic-access file declares none of these three keys.